**Briefing: accounts, credits and data transfer in the Strand AI connector for Claude**

*Subject.* Strand AI develops AI models that take data researchers already hold and predict biological readouts that are missing from it. Its connector in the Claude marketplace predicts spatial proteomics from H&E histology slides. This briefing covers how a connection is tied to an account, what reserves credits and how files move.

*Identity.* The connector authorizes access with OAuth. Each connection is bound by OAuth to one Strand AI user and organization.

*Credits.* Strand AI separates credit-free activity from activity that commits credits. Four kinds of activity are credit-free: reads, marker discovery, segmentation and dry-run estimates. A dry-run estimate is the credit figure shown for a job before it is submitted. When a researcher makes a real submission, the displayed estimate is reserved. A team can therefore look through its samples, see which markers are offered and price a job before any credits are set aside.

*Data path.* The bytes of slides and of results travel directly between the client and storage managed by Strand AI. This holds in both directions, for the slide going in and for the results coming out.

*Limits on use.* Slides have to be de-identified. Use is restricted to research, and clinical and diagnostic procedures are excluded.